# Questions and answers on writing a Python executor for browser use

An executor is the part of your application that drives the browser for the Claude API's browser use tool (`browser_toolset_20260801`) and produces the results. Members are the toolset's individual tools.

**What does the core loop look like?**
Go through `response.content` and handle blocks for which `block.type == "tool_use"` and `block.toolset_name == "browser"`. Begin each reply as `{"type": "tool_result", "tool_use_id": block.id, "toolset_name": "browser"}`. Then call your handler with `block.name` and `block.input` inside `try`/`except`. If it raises, place the error text in `content`, set `is_error` to `True`, and turn on a `failed` flag. While the flag is on, remaining blocks are marked as errors with the text `Not executed: an earlier action in this turn failed.`

**Must `content` be a list?**
No, a plain string works, and so does a list of content blocks. Text is the output of `navigate`, `read_page`, `left_click` and `type`. For `screenshot`, return an image block showing the viewport: `{"type": "image", "source": {"type": "base64", "media_type": "image/png", "data": ...}}`, where `data` holds the base64 PNG.

**Does `left_click` always receive coordinates?**
Its `target` parameter may be a viewport position with `x` and `y`, or it may be an element reference that `read_page` or `find` produced, written like `{"type": "ref", "ref": "ref_2"}`. Test `target["type"] == "ref"` and support both paths.

**Can I run a call as soon as it streams in?**
Hold off until the turn has finished. Each member's `input` does show up complete in one `input_json_delta` instead of in pieces, and the whole set of calls should be run once the turn is done.